Turning a seller's pasted list into saved Common Room records takes six stages in a fixed order: reading the list, separating rows already in Common Room from new rows, looking up the new rows in Prospector, scoring fit, presenting the results, and saving. Only approved rows are saved in that last stage. This sequence is the List Mode of the prospect skill, one of the skills in the partner-built Common Room plugin in Anthropic's knowledge-work-plugins repository.